**Recovering after a dropped connection**

When an app loses its connection while streaming a managed agent run on Claude Platform, a fresh stream alone won't fill the gap, since it delivers only events that occur after it opens. The fix is to open the new stream, then list past events to catch up. Some live events may duplicate listed ones, and those should be skipped. What makes this catch-up possible is the session's event history, which the server stores.